A studio lead at a small virtual-reality training company wants instructors and trainees to see each other on live video inside a 3D scene. Before estimating the work, she needs to know how many distinct pieces the integration has and the order in which they run.

The Unity Lifecycle Workflow document answers this. It belongs to the Video SDK skill of the Zoom plugin, in the partner-built section of the anthropics/knowledge-work-plugins GitHub repository. It describes a Zoom Video SDK integration in Unity as eight stages:

1. Get a token from the backend.
2. Initialize the Unity wrapper, the layer through which the app uses the SDK.
3. Bind SDK events.
4. Join the session.
5. Map state to the Unity scene and UI.
6. Handle media and participant updates.
7. Leave the session.
8. Dispose of the wrapper and resources.

Each stage leads directly to the next, so she can plan them as one sequence.